**A wrong or unreadable `forceLoginOrgUUID` value**

`forceLoginOrgUUID` names the Claude organizations allowed on a managed Claude Desktop device. If its value lists only the IDs of other organizations, or the app can't read the value, Claude Desktop runs on the managed profile alone and the Enterprise Admin Console's settings stop applying. To recover, correct the value and restart Claude Desktop. Should the console's settings still not return, ask the user to sign in to the organization again.